Above each engine lookup, a chess-coaching app shows a "coach's plan" box filled with whatever Claude reasoned before making its first call. The developer wants to know when that box will have content.

On the Claude API, the thinking type decides what precedes the first tool call:

- **Adaptive thinking:** reasoning appears when the request calls for it.
- **Extended thinking (deprecated):** reasoning always appears.
- **`"between_tools"`:** there is no reasoning.
- **`"disabled"`:** there is no thinking at all.

Only extended thinking yields reasoning every time at this point, and it is deprecated. With adaptive thinking, the app should look for a `thinking` block in the response and hide the box when none is present. Neither `"between_tools"` nor `"disabled"` supplies any reasoning for the box.